A single-key object is all the explanation that a Claude Managed Agents tool-use event gives when the policy is a fixed one. If the call paused for your approval because its resolved policy always asks, the event pairs `"evaluated_permission": "ask"` with `"evaluation": {"type": "always_ask"}`. If the call ran because its resolved policy always allows, the pair is `"evaluated_permission": "allow"` with `"evaluation": {"type": "always_allow"}`. For a custom tool, an allowed call still has to be run by your application. The nested determination and the `reason_code` belong to the `auto` form of `evaluation`.